**If I hook up more systems to month-end-prep in Anthropic's Small Business plugin, does the close itself work differently?**

No. The month-end-prep skill, part of Anthropic's Small Business plugin in the knowledge-work-plugins repository, can reconcile more systems: a ledger (MYOB, NetSuite, QuickBooks, Xero or Zoho Books), Shopify settlements, Ramp card spend, Expensify expenses, and payroll from Gusto or QuickBooks Payroll. Those additions widen what gets checked, but the procedure is fixed. The reconcile sequence stays the same, and so do the P&L (profit and loss) narrative and the format of the close packet, the month-end document the skill produces. Duplicate detection and split-transaction handling are also unchanged. The skill sums it up as "Same close sequence, same packet."